`"additionalProperties": false` is mandatory on each object in a Claude structured outputs schema, whether the schema is for JSON outputs or for a tool with `strict: true`. Any other value draws a 400 error from the Claude API. The `required` keyword is supported beside it:

```json
{
  "type": "object",
  "properties": {
    "isbn": { "type": "string" },
    "pages": { "type": "integer" }
  },
  "required": ["isbn", "pages"],
  "additionalProperties": false
}
```

Some schema rules and limits differ on Claude 5.5 and earlier models.